`mount_path` is the name of the field that positions a file resource in a Claude Managed Agents (beta) sandbox, and four SDKs spell it differently. Java and PHP use `mountPath`. C# and Go use `MountPath`. All three spellings refer to the same setting, a path rooted under `/mnt/session/uploads/`. The Python form is:

```python
resources = [
    {"type": "file", "file_id": "file_def456", "mount_path": "/config.json"},
]
```